**Q: When does `supplier-quote-request` refuse to proceed on a supplier-caused flag?**

Under the supplier-caused flag contract in the claude-for-manufacturing plugin, the skill blocks in four situations. If `approval_state` is not `approved`, it reports the flag as an unapproved finding and names who needs to own it. If `part_revision` is absent, it blocks because the revision check cannot clear. If `supplier_id` is absent, it blocks because there is no determination without a named supplier. If `evidence_against` is absent as a field, it blocks because that absence means the producer, `root-cause-capa`, did not follow its own ranking discipline of supplying contradicting evidence alongside supporting evidence.